`repository_url` is the required string body parameter of Validate Plugin Marketplace Repository, a Plugins API endpoint for Claude Enterprise organizations. It holds the `https://` URL of the public github.com repository containing the marketplace:

```json
{"repository_url": "https://github.com/example-org/example-marketplace"}
```

The endpoint returns a 400 if the URL exceeds 2,048 characters, uses another host or scheme, has a port other than 443 or 80, contains credentials, or does not name exactly `owner/repo`. A trailing `.git` or `/` is accepted. A private or missing repository is reported in the response, not refused.